**Why does session creation in Claude Managed Agents ask for an `environment_id`, and do I need a fresh one every run?**

The ID is required: no session can be created without it. It points to an environment, a reusable configuration template from which containers are spun up in Anthropic's infrastructure. Because the template is reusable, a new one per run is unnecessary. Anthropic takes care of scaling, container lifecycle and work orchestration.

With the TypeScript SDK, which adds the `managed-agents-2026-04-01` beta header automatically, you create one like this:

```ts
const env = await client.beta.environments.create({
  name: "my_env",
  config: {
    type: "cloud",
    networking: { type: "limited", allow_package_managers: true, allow_mcp_servers: true },
  },
});
```

Supply that environment's ID as `environment_id` when you create sessions.